**We mount the same uploaded dataset into lots of Claude Managed Agents sessions, and I noticed a different file ID for each one. Are those duplicates eating up our storage quota?**

No. When a file uploaded through the Files API is mounted in a session's sandbox, Claude Managed Agents (beta) creates a new `file_id` that refers to the instance of the file in that session. Seeing an ID that differs from your original upload is expected.

Those session copies do not count against your Files API storage limits, so mounting one dataset in many sessions doesn't use up the allowance through its copies. The field's spelling depends on the SDK: `fileId` in Java, `fileID` in PHP, and `FileID` in C# and Go.